# Questions about speed and capacity on Claude Fable 5.2 and Claude Mythos 5.2

**Can requests to these models use Priority Tier?**
No. Priority Tier supports neither Claude Fable 5.2 nor Claude Mythos 5.2.

**Is fast mode an option?**
Yes, in Messages API requests, for both models. The platforms that offer fast mode are listed per model, so confirm that your platform has it for the model you call.

**Does that extend to an agent in Claude Managed Agents?**
Treat agents separately. Claude Managed Agents has its own steps for moving an agent to a new model, distinct from migrating Messages API code. If the agent's `model` object contains `speed: "fast"`, delete that setting as part of the move. An agent that has an advisor holds a second model name, the advisor's `model`, which has to become `claude-fable-5-2` or `claude-mythos-5-2` in the same change.

**Will Claude Fable 5.2 traffic use up the rate limit of older Claude Fable models?**
It won't. Claude Fable 5.1 and Claude Fable 5 share a combined limit, and Claude Fable 5.2 has a limit of its own outside it.

**Does Claude Mythos 5.2 get a separate limit too?**
It doesn't. Claude Mythos 5.2, Claude Mythos 5.1, and Claude Mythos 5 all draw on one combined limit, so running them side by side divides the same capacity.

**Can any organization send traffic to Claude Mythos 5.2?**
Only organizations verified through Anthropic's verification programs, such as the Cyber Verification Program, can use it. Its capabilities are the same as those of Claude Fable 5.2. Access starts with an application to the program that covers your use case or a conversation with your Anthropic account team.